**Browser toolset results and their trust level**

The browser toolset, offered in beta in the Claude Python and TypeScript SDKs, lets Claude navigate, read, and interact with webpages through your driver. Everything a page returns along that route is to be treated as untrusted. Page text is the obvious case. The rule extends equally to screenshots, to console entries and network entries, to the titles of tabs, and to the names of downloads, because the page is where each of them comes from.